The cash flag in the alts-brief skill of Anthropic's Claude for Financial Advisors plugin weighs any known or expected near-term capital calls against the household's current cash balance and shows the comparison. It flags calls that would pull cash below a reasonable buffer. When the advisor has given no threshold, Claude is still to make the flag: it states the buffer it assumed as a figure, measures the calls against that figure, and asks for the advisor's own threshold in the close of the brief.